**Comparing the tool groups of the AWS Marketplace plugin for Claude**

The AWS Marketplace plugin, listed in the Claude marketplace on claude.com, connects Claude to AWS Marketplace. Sorted by the noun in each name, its tools fall into three groups of three, with two tools left over.

| Group | Tools | Verbs used |
|---|---|---|
| Solutions | `search_aws_marketplace_solutions`, `get_aws_marketplace_solution`, `get_aws_marketplace_related_solutions` | search, get |
| Reports | `get_aws_marketplace_recommendations_report`, `get_aws_marketplace_comparisons_report`, `get_aws_marketplace_evaluation_report` | get |
| Files | `generate_aws_marketplace_file_upload_url`, `get_aws_marketplace_uploaded_files`, `delete_aws_marketplace_uploaded_file` | generate, get, delete |
| Other | `ask_aws_marketplace`, `delete_aws_marketplace_conversation` | ask, delete |

The report group is the most uniform. All three names begin with `get` and end in `_report`, and they differ only in the kind of report: recommendations, comparisons or evaluation. Two of those words are plural and one, `evaluation`, is singular.

The file group is the most varied, since each of its three tools starts with a different verb. One name refers to an upload URL, one to uploaded files in the plural, and one to a single uploaded file.

The solution group holds the only tool that begins with `search`. Its two `get` tools are distinguished by their objects: a single solution in one case and related solutions in the other.

The two remaining tools fit none of these families. `ask_aws_marketplace` has the shortest name in the set, and `delete_aws_marketplace_conversation` is the only tool whose name mentions a conversation.